How much of the request do you want to change? In the Anthropic Go SDK, that question picks the function. Adjusting or adding individual body keys calls for `SetExtraFields`, restricted to trusted data for security reasons. Swapping out a whole object for a custom value, such as a bare number, calls for the generic function `param.Override`, whose type parameter names the struct being replaced. Here the illustrative `FooParams` is serialized as 12:

```go
// a number instead of an object
custom := param.Override[anthropic.FooParams](12)
```